Claude's ICD-10 connector serves two code sets with different formats. ICD-10-CM diagnosis codes have 3-7 alphanumeric characters, and ICD-10-PCS inpatient procedure codes have exactly 7. Shorter codes such as "E11" or "E11.3" are category headers, which serve as organizational groupings and are not valid for billing. Only fully specified codes with maximum detail are HIPAA-compliant.